**Identifying a 400 error from the Claude API cost endpoint**

When a request to Get Cost By Dimension (`GET /v1/organizations/analytics/cost`, in beta on the Claude API) fails with HTTP status 400, the response body can name the specific error. Read `error.details.error_code`: the code listed for this endpoint is `cmek_key_disabled`. The status alone does not identify that code, since requests from organizations with HIPAA readiness enabled also return a 400, and the general HTTP errors of the Claude API can occur on this endpoint too.